**Package locations of the Java streaming types**

`com.anthropic.core.http`, `com.anthropic.helpers` and `com.anthropic.models.messages` are the packages that hold the streaming types of the Anthropic Java SDK for the Claude API. The first contains `StreamResponse`, the object returned by `createStreaming`. The second contains `MessageAccumulator`, which builds the final message from events. The third contains both `RawMessageStreamEvent`, the event type, and `Message`, the finished result.

```java
import com.anthropic.core.http.StreamResponse;
import com.anthropic.helpers.MessageAccumulator;
import com.anthropic.models.messages.Message;
import com.anthropic.models.messages.RawMessageStreamEvent;
```